**`PreToolUse` and `PostToolUse` inside Claude Code subagents**

`PreToolUse` and `PostToolUse` are tool events in Claude Code, firing before and after a tool is used. Hooks on tool events apply inside subagents whether they come from settings files, managed policy settings or plugins. When defined in `settings.json`, they fire for a subagent's tool calls in the same way as for tool calls in the main conversation.